In a shared spreadsheet, a logistics-software vendor's admin records by hand which Claude roles go with which team, and the sheet keeps drifting out of date. A developer wants to generate it instead.

The Admin API's group list already includes the link. For a Claude Enterprise organization, `GET /v1/organizations/rbac_groups` (scope `read:rbac_groups` on an Enterprise Admin API key) returns `rbac_group` objects, and each one names its attached roles in `role_ids`:

```json
{
  "data": [
    {
      "type": "rbac_group",
      "id": "rbac_group_01UvWxYzAbCdEfGhIjKlMn",
      "name": "Engineering",
      "source_type": "direct",
      "role_ids": ["rbac_role_01CdEfGhIjKlMnOpQrStUv"],
      "created_at": "2026-03-18T10:01:42Z",
      "updated_at": "2026-05-02T08:55:09Z"
    }
  ],
  "has_more": false,
  "next_page": null
}
```

Role IDs begin with `rbac_role_`. Every row can also carry `id`, `name`, `source_type`, `created_at` and `updated_at`. The groups are in `data`, and the paging fields `has_more` and `next_page` sit beside it.